Writing tests, debugging failures, generating documentation and navigating increasingly complex codebases are the four tasks Anthropic lists when it says AI can take on entire implementation workflows. Engineering teams were the ones who discovered this, in Anthropic's telling. The claim appears in Anthropic's 2026 Agentic Coding Trends Report, which presents eight predicted trends for agentic coding in 2026.